**No partial credit for incomplete or contradictory answers**

Naming Canada and Europe but not the United States was enough to fail one answer about regional availability. Another answer correctly placed a tool in the Developer Console but omitted its May 10th, 2024 release date, and it failed too. A third argued at length for Claude 3 Haiku where the reference named Claude 3 Sonnet, and it was rejected for contradicting the core claim. One critical omission or one central contradiction meant a verdict of incorrect. This grading was done by Claude 3.5 Sonnet as judge in the recorded end-to-end evaluation of the Claude Cookbook RAG (retrieval augmented generation) guide, July 2, 2024.